**We swapped our operator service account. Does that touch customers who approved `offline_access`?**

It does if you use those customers' OAuth tokens: link them again. In Linked billing, under the Claude Platform OAuth beta, approving `offline_access` gives the connection a refresh token, and these situations call for relinking such a connection:

- You changed the operator service account and use this customer's OAuth tokens.
- The refresh token is nearing its 1-year expiry.
- A refresh token was lost or leaked, or you lost the code exchange's response.
- A refresh returned `invalid_grant`, or a failed refresh made you stop refreshing the customer. Here, rule out a suspension and a cause on your side first.

Relinking means unlinking the customer and having them approve again.